**Q: What was the Opus 4.8 Build Day? How big was it?**

The Claude Opus 4.8 Build Day was a hackathon that Anthropic held in San Francisco on June 13, 2026. It ran for 12 hours and was meant for founders and builders. Demand was well above the number of seats: more than 1,500 people applied, and 310 of them took part. Many participants traveled from around the world to attend. Each person received $500 in credits and had a single day to take an idea and turn it into a working demo using Claude Opus 4.8.